**Self-test: true or false on Claude API versions**

Each statement concerns the dated versions of the Claude API, selected with the `anthropic-version` header.

**1. "After version `2023-06-01`, every streamed event repeats all of the text generated so far."**
False. That describes the older cumulative style (`" Hello"`, `" Hello my"`, `" Hello my name"`). The server-sent events (SSE) format introduced in `2023-06-01` made completions incremental: `" Hello"`, `" my"`, `" name"`.

**2. "The `exception` and `truncated` response values disappeared in `2026-10-21`."**
False. Those legacy values were removed from responses earlier, in `2023-06-01`.

**3. "Under `2026-10-21`, a Messages API request with a `document` block directly in an `assistant` message is rejected."**
True. That version made such a request return a 400 error.

**4. "Wrapping a cited `text` block in a `search_result` block lets it pass in a `user` message under `2026-10-21`."**
False. A `text` block with a non-empty `citations` array in a `user` message returns a 400 error in both positions: sent directly, or inside a `search_result` block.

**5. "Any Claude model on Amazon Bedrock can use `2026-10-21`."**
False. On Bedrock the version is available for Claude 4.7 and later models. For earlier Claude models there, keep the API version already in use.

**6. "Both Google Cloud offerings received `2026-10-21`."**
True. It was made available on Claude Models on Google Cloud (Anthropic managed) and Claude Models on Google Cloud (Google managed), along with the Claude API, Claude Platform on AWS, and Microsoft Foundry.